**Q: My retrieval setup keeps returning mediocre chunks. Does Anthropic have a tutorial on giving chunks more context before they go into the embedding model?**

Yes. Anthropic's claude-cookbooks repository on GitHub includes a guide called "Retrieval Augmented Generation with Contextual Embeddings", located in the `capabilities/contextual-embeddings` directory. It teaches how to improve the performance of retrieval-augmented generation (RAG), the approach of enhancing Claude with domain-specific knowledge through retrieval. Traditional RAG typically splits documents into smaller chunks so that retrieval is efficient. The technique in this guide, contextual embeddings, adds relevant context to each of those chunks before the chunk is embedded. The order matters to the definition: the context is attached first, and the embedding step comes afterward.